Last month a recruiting team's screening app stopped answering mid-afternoon because it had hit its monthly cap, and nobody saw it coming. Their administrator, Lena, wants advance warning next time.

The app is connected through linked billing, the beta feature that bills a Claude Console organization for Claude usage in a third-party app. When a linked app has a spend limit, the organization's admins get an email once usage in that app reaches 80% of the limit, and another at 100%. With a $300 limit, that means emails at $240 and $300, and the first gives Lena a chance to raise the limit before requests are refused.

There are two exceptions. A $0 limit sends no email, and some organizations don't get these emails. Lena can also check what the app has cost this month on the Linked platforms page in the Claude Console.